The BLA (biologics license application) research track is Step 2B.3d of the clinical-trial-protocol skill in Anthropic's anthropics/healthcare repository, and it is used when the intervention is a biologic. Claude is instructed to query the Purple Book, the FDA database of biologics and biosimilars, and CBER guidance for the biologic class. From approved biologics it extracts similar products in the therapeutic class, the immunogenicity assessment approaches used, manufacturing/CMC complexity considerations, and biosimilar development pathways if a reference product exists.